**I've managed shared sites on other platforms, and permissions are always the painful part. Does the Spacefast plugin give Claude any tools for team membership, access, or handing a project to someone else?**

It does. The Spacefast plugin for Claude lists tools in all three areas. On the team side there are `acceptTeamInvitation` and `addSubTeamMember`. For access, the list has `approveSpaceAccessRequest` and `checkSpaceGrantAccess`. Transfers are covered by a pair, `acceptSpaceTransfer` and `cancelSpaceTransfer`. The access and transfer tools all carry "Space" in their names, which is Spacefast's term for what a team manages through a connected Spacefast account.